**Q: What checks belong around code that edits tool results in a TypeScript Claude agent? I'd like a checklist before I write it.**

Use three guards with the beta tool runner in Claude's TypeScript SDK. First, call `generateToolResponse()` only when `message.stop_reason === "tool_use"`, and fall back to `null` on other turns. Second, confirm that the response exists and that its `content` is not a string before you iterate over blocks. Third, edit only blocks whose `type` is `"tool_result"`.

```typescript
const toolResultMessage =
  message.stop_reason === "tool_use" ? await runner.generateToolResponse() : null;

if (toolResultMessage && typeof toolResultMessage.content !== "string") {
  for (const block of toolResultMessage.content) {
    if (block.type === "tool_result") {
      block.cache_control = { type: "ephemeral" };
    }
  }
}
```

This goes inside `for await (const message of runner)`. The edit shown enables prompt caching, and the runner appends the changed result for you.